`anthropic-version: 2026-10-21` is the version header in Anthropic's curl examples for Create User Profile, the beta Claude API endpoint that registers a platform's end customer. The same value appears on all three platforms shown: the direct Claude API, Claude Platform on AWS and Google Cloud (Anthropic managed). None of these examples includes an `anthropic-beta` header, which is an optional header on this endpoint.

```bash
-H 'anthropic-version: 2026-10-21'
```